**Reviewing a schema for Claude structured outputs. Where exactly is PHI off limits: only field names, or allowed values too?**

Both. Protected health information (PHI) must stay out of the whole JSON schema definition that you send with a structured outputs request. Go through these four places in your review:

- property names
- `enum` values
- `const` values
- `pattern` regular expressions

Structured outputs, the feature that makes Claude's responses follow your schema, is HIPAA eligible. The safeguards apply to message content, meaning the prompts you send and the responses Claude returns, so that is the only place PHI should appear. The schema is compiled into a grammar and cached separately, without the same PHI protections.